**I got admin duty for an MCP tunnel last week and was told to "get it current". What should I look at before doing anything?**

Open the tunnel's page in Claude Enterprise under **Organization settings > Tunnels** (https://claude.ai/admin-settings/tunnels). Four things there show what the tunnel runs now: whether it has a **Connect tokens** section, whether it shows a **Beta** badge, whether it lists a **Beta token**, and which banner appears, if any.

That combination is your starting point, and it determines which migration steps apply. You need to migrate when the tunnel is not on a supported release or when it needs a later one. Read the page before picking a procedure, because steps written for a different starting point can cut the tunnel off.